Flashcard decks in a chemistry study app are generated with two halting words, "END" and "STOP", passed in the request's `stop_sequences`. The developer inspects the text to guess which word fired, and separately has no plan for requests that Claude declines.

Claude Messages API responses carry companion fields for both cases. When `stop_reason` is `"stop_sequence"`, Claude emitted one of your `stop_sequences`, and the `stop_sequence` field names it. An excerpt:

```json
{
  "stop_reason": "stop_sequence",
  "stop_sequence": "END"
}
```

When `stop_reason` is `"refusal"`, Claude declined to respond. The field to read is then `stop_details`, and the next step is a retry on a fallback model. On an ordinary `end_turn` response, such as a plain completed answer, both companion fields can be `null`. Requests with Resumable Messages (beta) enabled handle `refusal` through the Resumable Messages steps.